Writing a prompt for Claude in his team's Slack channel, backend developer Luis gets stuck on one line: where should Claude find the Google token to put on its request? He considers pasting one into the thread.

With a Google Cloud connection in Claude Tag, he doesn't supply one. Agent Proxy exchanges Claude's short-lived identity token and attaches the resulting Google credential to each request at the network boundary, outside the sandbox. A plain command with no credential in it works as a check:

```text
curl -sS -o /tmp/resp.txt -w '%{http_code}' https://storage.googleapis.com/storage/v1/b/example-reports
```

This call needs `storage.buckets.get` on the bucket and `storage.googleapis.com` under **Allowed hosts**, and it must run in an agent session such as a Slack channel, not a direct message. Luis should also expect one limit: some Cloud Storage requests don't work through the connection.